Marcus is an Owner on his company's Enterprise plan. He would like the backend group to run coding sessions in the cloud while the sales operations group goes without, and he wants to decide that by role.

Claude Code 2.1.310 gave him the controls. The release added Claude Code cloud sessions and Remote Control permissions to Enterprise custom roles, so Owners can control access to each by role. Marcus can settle who gets cloud sessions and who gets Remote Control through the custom roles he manages.

The same release changed what happens in admin settings. Turning on Cloud sessions or Remote Control now asks for confirmation and lists the custom roles that have that permission. Before Marcus confirms, he can read the list and check that the backend role appears and the sales operations role does not.